**The remote GitHub MCP server in the Claude Agent SDK**

The remote GitHub MCP (Model Context Protocol) server gives a Claude Agent SDK agent GitHub tools over HTTP at `https://api.githubcopilot.com/mcp/`. It is configured with `type: "http"` and an `Authorization: Bearer` header that holds a GitHub personal access token. That token needs read access to the repositories you query, and an environment variable can supply it. The configuration shown is TypeScript.

```bash
export GITHUB_TOKEN=YOUR_GITHUB_PAT
```

```typescript
mcpServers: {
  github: {
    type: "http",
    url: "https://api.githubcopilot.com/mcp/",
    headers: {
      Authorization: `Bearer ${process.env.GITHUB_TOKEN}`
    }
  }
}
```